A travel booking assistant scales its token renewal service from one instance to four. The on-call engineer realizes that two instances could renew the same agency's Claude credentials, or that a proxy could quietly resend a request.

In Linked billing, part of the Claude Platform OAuth beta, a refresh token sent again more than 30 seconds after its first use ends the customer's connection. Three practices prevent a late resend:

- Turn off automatic retries for the refresh request, both in the HTTP client and in any proxy.
- Refresh from one service, one refresh at a time per customer. Replicas share a lock, held from reading a customer's stored tokens until the new ones are stored.
- Store the new refresh token before using the new access token.

The engineer adds the shared lock across the four replicas and disables the proxy's retries for this request.